# Briefing: where code lives in anthropic-sdk-python

New contributors to the Anthropic Python SDK can find the layout rules in the repository's `CLAUDE.md`. This briefing summarizes them.

**Hand-written code** is in `src/anthropic/lib/`. It has seven helper packages: `streaming/`, `tools/`, `credentials/`, `environments/`, `middleware/`, `sessions/` and `_parse/`. Four shared modules sit alongside them: `_files.py`, `_retry.py`, `_scoped_client.py` and `_stainless_helpers.py`.

**Platform clients are not implemented there.** Although `lib/` contains modules with the same names, those modules only re-export the clients. The generator writes the real code to `src/anthropic/_cloud_clients/` and the tests to `tests/cloud_clients/`. Each new client is a package with `_client.py` plus an `__init__.py` exporting the client classes and nothing else.

**Code that several tools use** belongs in a shared module, for example `lib/tools/_files.py`. It should not be tucked into a private class inside one tool's file.

**Within a file**, order follows importance. The classes a reader came for are at the top, and small internal helpers are at the bottom.

**At a package boundary**, `__init__.py` names each public import explicitly so the public surface shows up in review. Two forms are in use: listing the name in `__all__`, or re-exporting it like this:

```python
from ._client import Foo as Foo
```

Star imports are not added. Any type that appears in a public signature gets re-exported, while internal helpers are kept out of the public package.